Kwame has fixed the leftover images that appeared on shared screens when his Windows app's window was dragged. For consistency he tries to make the same call on the object that shows participant video, and the method isn't there.

That is expected in the Zoom Meeting SDK for Windows. `HandleWindowsMoveMsg()`, which forces the SDK to re-present at a window's new coordinates, is declared on the screen share interface alone:

```cpp
// On ICustomizedShareRender only
virtual SDKError HandleWindowsMoveMsg() = 0;
```

It exists on `ICustomizedShareRender` and not on `ICustomizedVideoContainer`, the interface for the video surface. The Zoom plugin's Custom UI architecture page offers a tentative explanation: the video container likely handles window moves internally, or it uses the FLIP model (D3D11 with the DXGI flip model), which doesn't have this issue. The page presents this as a likelihood. Kwame makes the call for the share render only.